**Q: I already trusted my `~/code` folder in Claude Code. Why doesn't the `headersHelper` in `~/code/app/.mcp.json` run?**

Trust on a parent folder doesn't count here. Claude Code executes a `headersHelper`, the command that generates an MCP server's request headers, as an arbitrary shell command. For a server in a project `.mcp.json` or at local scope, it therefore runs the helper only after you accept the trust dialog for the project directory the server is declared in.

Running non-interactively doesn't get around the check either. A `claude -p` or SDK session receives automatic trust for hooks in settings files, but that trust does not extend to these helpers. This rule applies from v2.1.238. Until the project directory is trusted, the server connects with its static `headers` alone.